A short agent job can gain nothing, or lose money, from attempts to shrink its context mid-run. Anthropic's 20-issue triage job on Claude Sonnet 5 cost $0.42 USD a run with prompt caching, image resizing and tool search on. A 73% cost increase followed when context editing was added. A 7% decrease came from compaction, which fired a single time late in each run; changes below 10% were treated as no change. Every search result stayed within 2,000 characters, so the prune had nothing to rewrite. These three techniques are the context lifecycle levers.